A real estate agent checks her wallet activity over breakfast and sees a purchase she has no memory of requesting. She connected that wallet to Claude Duet some time ago to buy staging supplies, and another request is waiting for her approval.

When someone doesn't recognize a purchase made with Link, Stripe's digital wallet, three actions apply:

1. Deny any pending approval requests. Claude Duet can't pay with Link until she approves the amount in the Link app.
2. Disconnect Link from Claude Duet by selecting her Claude Duet avatar, selecting payments, choosing Link, and selecting "Disconnect."
3. Contact Link Support promptly at https://support.link.com/topics/link-agent-wallet, which handles unrecognized Link payments.

Link is available only in Claude Duet, a research preview for Pro and Max plans in the US, and it requires a US payment method.